**Q: Manual approvals in Claude Code slow me down, but I'd rather not have a classifier model deciding for me. Is there a middle ground on my laptop?**

Yes. Keep Manual mode and add Claude Code's built-in Bash sandbox in its auto-allow mode. Launch the session like this:

```bash
claude --permission-mode default
```

Once inside, run `/sandbox` and select auto-allow. The combination is meant for local iteration with fewer prompts, and it doesn't involve the classifier that auto mode uses to review actions. The sandbox supplies the isolation this setup needs by controlling what a command can reach when it runs. Two limits apply. The built-in Bash sandbox is available on macOS, Linux, and WSL2, and some commands still trigger a permission prompt even with auto-allow selected.